`vault_credential.deleted` reports, through Claude Managed Agents webhooks (beta), that a stored credential has been deleted. The deletion may have targeted that credential directly, or it may follow from deleting the vault that held it; a vault is the group of credentials belonging to one end user. Deleting a vault emits `vault.deleted`, and each underlying credential gets its own `vault_credential.deleted` event as well.